The plan-my-day skill, one of the skills in the Task Manager for GoHighLevel plugin from the Claude marketplace, builds a plan for the day or the week out of GoHighLevel tasks. It draws on tasks that are overdue, due today and due later, puts them in a sensible order and shows the customer behind each one. It is meant for questions such as what to do today or what is on one's list.